A night-shift paramedic named Devon wears a Garmin watch for cycling and an Oura ring for sleep. He has months of data in two places and no simple way to ask whether his rough nights line up with his weak rides. He would also like tomorrow's session to appear on his wrist without typing it in.

The athletedata plugin in the Claude marketplace addresses both wishes. According to its listing, it connects Garmin, WHOOP, Oura, Apple Health and 40+ apps so that Claude can analyse training, sleep and HRV (heart rate variability) and send workouts straight to the user's watch. The connection therefore works in two directions: data comes in for analysis, and workouts go out to the device. Devon adds athletedata to Claude, connects Garmin and Oura, and asks about his sleep and rides together.